ARAG Spain Insurance Products is a connector listed in the Claude marketplace. Its job is to help users discover which ARAG insurance products in Spain may fit their needs and to explain the protection those products offer in plain language, so that users can take the next step. InfiniteWatch publishes and operates the connector, and it does so with ARAG's authorisation.